**Q: Our Claude system prompt has grown through years of edits by different people. I suspect it slows responses down. Is there a tool for spotting the cruft?**

Yes: the `prompt-audit` subcommand of the `/claude-api` skill. Use it when the prompt text itself is the lever, meaning the thing you would change to shorten the wait. Its pattern tables and its keep list are the reference for instructions that are dated, repeated or contradict each other.

Before auditing, look at your own code and work out what the prompt holds, what could go, and which part of the wait a shorter prompt would move. When you ask `/claude-api latency-optimize` whether a prompt can be shorter or cleaner, it answers those points first, then runs `prompt-audit` where the text is the lever and folds the findings into its reply.